**Q: First week with the Claude API. When people talk about "a refusal", what is there to learn about it as a piece of the response?**

Three aspects describe it. A refusal, which is what you receive when Claude refuses a request, has fields, and those are what your code reads. It also has timing: when a refusal arrives is part of its specification. Finally, it has a refusal category, and each value of that category covers a defined scope. Anthropic splits this across two reference pages. "Refusal responses" describes the fields of a refusal and when it arrives, and "Refusal categories" explains what each category value covers. Reading those two in that order gives you the shape first and the classification second.